On Claude Sonnet 5.6, the model offering the best combination of speed and intelligence, the effort parameter accepts `low`, `medium`, `high`, `xhigh` and `max`. Effort determines how many tokens the model spends. Begin with the default, `medium`, set it explicitly, and test the alternatives on your own tasks. Dropping to `low` saves tokens, but the model checks its work less. When `medium` falls short, try `high` and `xhigh` first, since `max` can consume many more tokens for no gain.